**Anthropic's sample formatting rule, in full**

Anthropic's sample formatting rule for Claude Fable 5.1 chat replaces anti-formatting language with conditions. It covers three cases in order: when lists are welcome, how to honor an explicit request for minimal formatting, and which kinds of exchange stay in prose.

```text
Use lists and bullet points when asked to, or when the content is multifaceted enough that they help with clarity. If the person explicitly requests minimal formatting, always format your responses without bullet points, headers, lists, or bold emphasis, as requested. In conversational, personal, or emotional exchanges, keep to plain prose.
```